**Q: Am I right that the Zoom plugin's example router can add the OAuth skill even when my prompt never mentions auth?**

You are. In the example `zoom-general` router from the Zoom plugin in Anthropic's knowledge-work-plugins repository, `buildChain` assembles the chained skills, the ones used alongside the primary skill. It adds `zoom-oauth` when any of eight keyword signals is set: OAuth, REST API, MCP, webhooks, websockets, phone, team chat or virtual agent.

```ts
if (s.oauth || s.restApi || s.mcp || s.webhooks || s.websockets || s.phone || s.teamChat || s.virtualAgent) {
  chain.add('zoom-oauth');
}

// Optional server framework.
if (s.rivet) chain.add('rivet-sdk');
```

As the second check shows, the Rivet signal brings in `rivet-sdk` as an optional server framework. `chain` is a `Set`, and `chain.delete(primary)` removes the primary skill at the end to avoid listing it redundantly.